An operations lead wants her agent to consult the team's procedures before it acts and to add whatever it picks up along the way. She has never written this kind of Terraform block and would like a known starting point to copy.

The reference page for `anthropic_beta_memory_store` in the Anthropic Terraform provider has an example for this case. It creates a memory store, a named container for agent memories, and sets only two arguments, `name` and `description`:

```terraform
resource "anthropic_beta_memory_store" "example_beta_memory_store" {
  name        = "team-runbooks"
  description = "Runbooks the agent reads before acting and extends with what it learns."
}
```

Both values are samples, so she can replace them with her own. Only `name` is required, while `description` is optional. The example sets none of `betas`, `deletion_protection` or `metadata`.